**Why a new Claude Tag credential is on everywhere, or off everywhere**

An admin may save one credential in Claude Tag and find it active in all workspaces and channels immediately, then save another and find it active nowhere. The difference is the host. For custom connectors created from the **Claude's connectors** tab, a host that is new to the tab is turned on everywhere at save time. A credential for a host that already appears under **Custom hosts** stays off in every place until the admin picks where it applies.